The `--agents` flag in Claude Code, which normally takes inline JSON defining subagents for the session, also accepts the path to a JSON file holding the same object. This serves definitions too large to pass on the command line:

```bash
claude -p --agents ./agents.json "Review my changes"
```

Two conditions apply. The file form works in non-interactive mode only, because an interactive session refuses a file path, and it requires Claude Code v2.1.281 or later.